**What `structured-outputs-2025-11-13` unlocks**

`structured-outputs-2025-11-13` is a beta header value that permits continued use of `output_format`, the Claude API's deprecated schema field from the structured outputs beta:

```text
structured-outputs-2025-11-13
```

A request that carries `output_format` and includes this beta header can still use the field. The same request with the header missing gets a 400 error. The replacement field, `output_config.format`, has no such header requirement.